**Q: What fixes does Anthropic's re:Invent 2025 coding agent demo suggest for a server that can't start because its port is taken, and for errors about reading something undefined?**

Both appear among the common issues in the Debugging Guide of `anthropics/riv2025-long-horizon-coding-agent-demo`, which is archived and no longer maintained.

For "Port already in use," the agent checks the port, kills the process, and then restarts the server. In the first command, `<backend_port>` is a placeholder for the backend's port number:

```bash
lsof -i :<backend_port>
pkill -f "node server"
```

For "Cannot read property of undefined," the guide lists three actions: add existence checks, log the object before accessing it, and check async timing.